Arborgold, a software company, was the flagship engagement for Caylent Accelerate and one of the earliest for that Claude-based delivery system from the AWS consultancy Caylent. Arborgold had carried its SQL Server estate for more than a decade, with 2,500 stored procedures across five database clusters, and the target was Amazon Aurora PostgreSQL. Accelerate began by reading the whole estate and found that 1,850 of the 2,500 procedures were dead code no workload had touched in years. A manual team would have translated them anyway; Claude retired them.